**`update(..., default_installation_preference=...)` on a marketplace**

`client.organization.plugin_marketplaces.update()` is the Python SDK call for `POST /v1/organizations/plugin_marketplaces/{marketplace_id}` in the Claude Enterprise Plugins API. It accepts one updatable field, `default_installation_preference`, and that field is required.

```python
import anthropic

client = anthropic.Anthropic()

marketplace = client.organization.plugin_marketplaces.update(
    "marketplace_01Lp8uM5qS1yG6tV3aW4kQ7r",
    default_installation_preference="available",
)
```

Each plugin in the organization-owned marketplace that lacks an organization-wide setting of its own then reports the value as its `organization_installation_preference`. Plugins added afterwards do the same. The key needs `write:plugins`.